**Q: New here, using Claude Sonnet 5.5. People warn about "breaking the cache," but what does one break add to my bill in a long chat?**

A break means the API writes cached prompt text again instead of reading it. Anthropic priced this in October 2026 on a Messages API conversation of about 101,000 tokens in the 5-minute prompt cache, counting the prompt side of one request at list prices. On Claude Sonnet 5.5, a system prompt edit cost $0.25 and a top-level effort change cost $0.20. The alternatives that kept the cache, a mid-conversation system message or a per-message effort change, cost $0.010 each. On the Claude API, the system prompt edit can also get a 400 error when an earlier thinking block is sent back.